**The deprecated `id` field of `BetaManagedAgentsDeletedCredential`**

`id` is a deprecated string field of the `BetaManagedAgentsDeletedCredential` object, the confirmation returned by the Claude API's beta Delete a Credential endpoint. It holds the unique ID of the deleted credential (`vcrd_...`). Code should read `vault_credential_id` instead. The two fields never differ, because `id` always has the same value as `vault_credential_id`.